**`DataLimitation` and missing merchant data**

`DataLimitation` is the type used for store-wide data gaps in a merchant backend built on anthropics/commerce-agents: the gaps go in a `limitations` list in `get_merchant_context`. The commerce-builder plugin's `/scaffold-commerce-agent` command gives Claude two further rules for narrower gaps. Each figure the platform lacks is returned as `None` with a `note`, and never as zero. Alerts and issues for which the platform has no object are either derived from stock and orders or returned empty with a `note`.